**What actually happens, step by step, when a Claude conversation gets compacted?**

Compaction starts when the context window, the size-limited space holding your conversation, nears its limit. It has three steps:

1. The app notices. Instead of sending a request that might overload the context window, it withholds your next turn and initiates compaction.
2. Claude summarizes. It receives the conversation so far with a prompt like "attached is a conversation between a human and a model. Please produce a summary of everything that has happened so far."
3. The conversation continues. The summary replaces the conversation history, and your withheld query is then passed to Claude for a response.

Your message is still answered, though the summary behind that answer may drop details.